At a meal-kit company, an admin keeps adjusting Claude's settings for a Slack channel by hand, and the adjustments keep vanishing after the infrastructure pipeline runs. The developer has resorted to a pinned message asking people not to touch anything.

The vanishing is expected. When Anthropic's Terraform provider manages Claude Tag settings through the `anthropic_beta_claude_tag_*` resources, Terraform reverts manual edits: the next `terraform apply` undoes most changes made outside Terraform. A resource declares the complete settings of one channel or workspace, so a change meant to last belongs in the configuration file.

Claude Tag read-only mode replaces the pinned message. It stops most manual edits before they happen, which spares admins from making changes that a later apply would undo. Both behaviors cover most edits, not all of them. The Claude Tag API behind these resources is in beta for Claude Enterprise organizations only.